# Decision guide: can this federation issuer be edited through the API?

A federation issuer in the Claude API represents an external OIDC identity provider that an organization trusts. Before calling the beta endpoint `POST /v1/organizations/federation_issuers/{federation_issuer_id}` with an `org:admin` OAuth access token, work through four questions.

**Is the issuer archived?**
If so, stop here. Updates to archived issuers return HTTP 400, and the way forward is to create a new issuer.

**Which scopes do its federation rules have?**
Two scopes matter here: `workspace:developer` and `workspace:inference`. If the issuer backs a rule whose scope is anything else, the update may call for a Console session, so allow for that before automating the change.

**Are you changing `issuer_url` on a discovery-mode issuer?**
For every issuer, a new `issuer_url` (minimum length 1) replaces the `iss` claim value that tokens are matched against. When the issuer is in discovery mode and lacks a `discovery_base`, the same URL is where Anthropic retrieves the OIDC discovery document and signing keys. Proceed only if you also intend to repoint the JWKS source.

**Is the new URL a well-known shared platform?**
Then examine each live rule under the issuer. The change is rejected for as long as any of them would leave tenant identity unconstrained.

| Situation | Outcome |
|---|---|
| Issuer archived | 400; create a new issuer |
| Backs a rule outside the two workspace scopes | Console session may be needed |
| New URL, discovery mode, no `discovery_base` | JWKS source moves too |
| New URL on a well-known shared platform, a live rule not constraining tenant identity | Rejected |